**Can one MCP tunnel be served from more than one place?**

Yes. In Claude Enterprise, a team that operates two clusters, or a cluster and a separate machine, doesn't need a second MCP tunnel for the second location. One tunnel can span them. What each location needs is a separate deployment of the tunnel stack, called an install. For example, a tunnel on two Docker Compose hosts has two installs, one per host, and both serve that same tunnel.